A first-year teacher stares at a broad writing standard and cannot tell how to break it into objectives for a single class period. Anthropic's `k12-lesson-plan-creation` skill handles this step with the Learning Commons Knowledge Graph when it is connected. After resolving the English Language Arts standard and storing its `caseIdentifierUUID`, the identifier that later calls need, Claude is told to call:

```
find_learning_components_from_standard(caseIdentifierUUID)
```

Learning components are descriptions of the sub-skills within a standard. The skill says to extract up to 5 of them, if any are available, and to use them directly as the SWBAT ("students will be able to") bullets in Section 2 of the lesson plan. Any components beyond those are discarded.